**A badly formed secret makes an MCP webhook subscription fail with `InvalidParams`**

An MCP server has to answer `InvalidParams` when a webhook subscription's signing secret is not in Standard Webhooks symmetric form. Under the Model Context Protocol Events extension (SEP-3415, Final, created 2026-10-05), that form is `whsec_` plus 24 to 64 random bytes encoded as base64, as in `"secret": "whsec_<base64-of-24-to-64-random-bytes>"`. The server will not create the HMAC key, so it must always come from the client side. The mandatory `events/subscribe` field that carries it is `delivery.secret`.